**Some product descriptions from my Claude batch got saved to the wrong products. My Go code increments an index `i` while reading results. Related?**

That index is the likely cause. The Message Batches API returns results in any order, so the fifth item you read isn't necessarily the fifth request you sent. Each item that `stream.Current()` yields from `ResultsStreaming` in the Go SDK has two parts: `CustomID`, which identifies the original request, and `Result`, which holds the outcome. Look the product up by `CustomID` and drop the counter:

```go
stream := client.Messages.Batches.ResultsStreaming(ctx, batch.ID, anthropic.MessageBatchResultsParams{})
defer stream.Close()
for stream.Next() {
    result := stream.Current()
    product := productsByID[result.CustomID] // your own map
    fmt.Println(product, result.Result.AsAny())
}
```

When creating the batch, set each request's `CustomID` to the key you use in that map.